**AWS refuses the first request**

An engineer at a bike-share company runs her first Python script against Claude Sonnet 5, moments after the admin says access is ready. The terminal shows `PermissionDeniedError` instead of a reply.

With Claude in Amazon Bedrock, this error from Anthropic's Python SDK means AWS refused the request with status 403: the credentials sent aren't allowed to make it. She tries these fixes in order:

1. Run `aws sso login`, since her sign-in may have expired, and rerun the script.
2. Ask the admin to check that the role has `AmazonBedrockMantleInferenceAccess` (for the bedrock-mantle endpoint) plus `aws-marketplace:Subscribe`, `aws-marketplace:Unsubscribe` and `aws-marketplace:ViewSubscriptions`, and that the account has a payment method for AWS Marketplace purchases.
3. If this is the account's first call to the model, wait 2 minutes after permissions are in place, then retry. The model subscription can take up to 2 minutes, and calls may be refused until it completes.